After noticing that live replies occasionally freeze partway, the developer of a karaoke-night playlist builder wrote a routine to detect missing words in the middle of the text and wait for them to turn up later.

That routine guards against the wrong failure. Event deltas in Claude Managed Agents (beta, header `managed-agents-2026-04-01`) are best-effort previews of response text, and under load the server might shed them for an event. Shedding has a predictable shape. The text already received is a contiguous prefix, meaning an unbroken run from the beginning with no holes in it, and no further `event_delta` events follow for that event. The preview simply ends early.

The app can delete the gap detector. It should leave the partial text on screen and replace it when the buffered `agent.message` arrives, which is complete even after shedding. The partial text must never be treated as final.